To count the tokens of a turn that the Anthropic TypeScript SDK resumed automatically with `betaAutoResumeMiddleware`, first consider how many models served it. With a single model, the turn's total is in `usage`. With several models, that field reflects just the last one, and the figures for every model are found in `usage.iterations`. Request settings work differently from this reporting: each individual request gets its own `max_tokens` and `timeout`, so neither setting bounds the whole turn.